# Troubleshooting: gateway `code` settings don't apply in Claude Desktop's Code tab

**Symptom.** A Claude apps gateway policy holds Claude Code settings under its `code` key, but Claude Desktop's Code tab either refuses to start or runs without them.

**What must be true.** Some provider and model variables aside, `code` settings apply in the Code tab only when four conditions hold together:

1. The policy has a `desktop` key too; `desktop: {}` qualifies.
2. Claude Desktop is at version 2.9939.2 or later.
3. The Claude Code managed settings on the machine that runs the session name this gateway. For an SSH session, check the remote host.
4. That machine reaches the gateway over HTTPS on a private network.

**Reading the symptom.** When conditions 1 and 2 hold but 3 or 4 fails, the result depends on the connection and on the Claude Code version bundled with Claude Desktop:

| Connection | Bundled Claude Code | Result |
| - | - | - |
| HTTPS | v2.1.296 or later | The Code tab doesn't start, and the reply to the user's prompt gives the reason |
| HTTPS | Earlier | The Code tab starts without the `code` settings, and the session gives no notice |
| Plain HTTP | Any | The Code tab starts without the `code` settings |

**If the trouble began after renaming `cli` to `code`.** Check condition 3 first. The client-side managed settings belong on the session machines before that rename is made.

**If all four conditions are met.** Look at any proxy in front of the gateway. A proxy that answers `/managed/settings` with a 404 of its own also makes the Code tab start without the `code` settings.